**I keep seeing `BetaFilePolicy` in the Claude browser toolset. What is it responsible for?**

A `BetaFilePolicy` governs files moving in and out of the browser in the Claude Python and TypeScript SDK browser toolset (beta). For uploads, it vets the paths and the document IDs of each upload. For downloads, it determines whether Claude sees the path of the downloaded file.

The SDK ships a policy for the local case, `BetaLocalFilePolicy` in Python and `BetaNodeFilePolicy` in TypeScript, which checks paths on the SDK process's filesystem. A remote browser uses a different filesystem, so enabling `file_upload` there requires a driver with its own `BetaFilePolicy` that checks upload paths where the browser runs. The computer toolset class has no file policy.